**Terraform apply: when a second run helps**

A Terraform apply for Enterprise Frontier Safeguards (EFS, beta) customer-owned storage can be repeated after a first attempt that failed partway, and the repeat creates whatever is missing. A second run is useless in one case: another AWS account already has a bucket with the name you entered. Terraform creates nothing then. Delete the storage destination in the Claude Console, connect a new one with another bucket name, and apply the commands that the dialog gives you.